Looking through Claude Code's `/config` menu for a way to change the time zone of displayed times turns up nothing, because the menu has no entry for it. The option exists only as a key that you add to a user, project, local or managed settings file. That key is `timeZone`, it takes an IANA time zone name, and it works on Claude Code v2.1.257 and newer.

```json
{
  "timeZone": "Europe/Dublin"
}
```